**`feat/url-elicitation` reference implementation**

`feat/url-elicitation` is a branch of ArcadeAI's `mcp-typescript-sdk`. Model Context Protocol (MCP) proposal SEP-1036 (created 2025-07-22, Final) lists it as the TypeScript client/server reference implementation of URL mode elicitation, the mode that directs users to a URL for out-of-band interactions. The proposal links to it as a GitHub comparison against `main` of the modelcontextprotocol/typescript-sdk repository:

```
https://github.com/modelcontextprotocol/typescript-sdk/compare/main...ArcadeAI:mcp-typescript-sdk:feat/url-elicitation
```

SEP-1036 records the design as accepted, and the current MCP specification is authoritative.